**Must the Claude button be a link? Our Linked billing flow starts from a form.**

It can be a submit button. When your back-end route needs a form submission, such as a `POST`, replace the `<a>` with `<button type="submit" class="claude-button">` inside a form whose action is that route. Keep the same logo and words; the same styles apply.

```html
<form method="post" action="/claude/billing/link">
  <button type="submit" class="claude-button">
    <!-- logo SVG -->
    Link your Claude organization
  </button>
</form>
```

Check your Content Security Policy as well. If it has a `form-action` directive, add `https://auth.claude.com` to it, because your route redirects there. The sign-in button works the same way. Both belong to Claude Platform OAuth, a Beta Service that can change and might not be suitable for production use.